A company that scripts walking-tour audio has fourteen near-identical saved assistants with names like "copy for Halloween" and "copy without search". Each was cloned for a single job because nobody wanted to disturb the original.

Clones are unnecessary in Claude Managed Agents (beta, header `managed-agents-2026-04-01`). An agent is the stored, versioned configuration that sessions reference by ID, and a single session can override five of its fields without changing the agent:

- `model`
- `system`
- `tools`
- `mcp_servers`
- `skills`

The Halloween tour can run with a spookier `system` prompt in its own session while the stored tour writer keeps its usual voice. Overriding `model` needs care, because the override replaces the agent's `model` object in full and the agent's `effort` level isn't carried over. Set `effort` inside the override's `model` object to choose that session's level. Amazon Bedrock handles some agent setup differently.